When a rule's regex fails to match, three steps are advised: test the regex separately, look for escaping issues (patterns in YAML should be unquoted, as in `pattern: rm\s+-rf`), and begin with a simpler pattern that is refined afterwards. Import errors call for different checks, namely running `python3 --version` to see that Python 3 is available and verifying the plugin's installation. Both sets of advice are in the hookify plugin's help.